**`umask 022` and the archive location in a Docker Compose upgrade**

`umask 022` is the command to run before extracting a new self-hosted Claude Managed Agents archive for Docker Compose, if your current umask is stricter than `022`:

```bash
umask 022
```

Skipping it under a stricter umask means that the new stack doesn't start. The archive's location matters as well. Put it in a permanent directory, because the new stack runs from there.